To see how much a cost code such as CC-1042 cost in projects versus in chats and sessions, a Claude Enterprise Primary Owner, Owner, or custom role with Analytics view and Billing view access picks that code's tag in the "Group by" menu. Results can be limited by date with "Period" and by product with "Product," then saved with "Export CSV." Today's usage is not included, because figures end at the close of yesterday, UTC. These controls are on the Spend by tag page under Organization settings > Spend > Usage.